**Q: If I tell Claude "Give me another month of posts" with the small-business plugin's social-content-engine skill, what should it do first?**

The skill tells Claude to open your existing content calendar before anything else and to extend it rather than rebuild it. Claude is to report what was published since the last run, what is still scheduled and where the gap starts, then propose continuing from that gap and confirm the posting cadence with you. The skill's gotchas file in Anthropic's anthropics/knowledge-work-plugins repository gives this example:

```
Open the existing calendar first, then report:
  Published since last run: 6 posts (Jun 2 – Jun 24)
  Still scheduled:          4 posts (through Jul 6)
  Gap starting:             Jul 7

"I'll extend from Jul 7. Same cadence, three a week?"
```